**One entry of `tools`, with the naming rule applied**

Each item in `tools`, a top-level parameter of a Claude API request, defines one client tool through `name`, `description` and `input_schema`. The `description` is detailed plain text, and `input_schema` is a JSON Schema object for the expected parameters. Names must match `^[a-zA-Z0-9_-]{1,128}$`, which permits up to 128 letters, digits, underscores and hyphens, and excludes dots and spaces.

```json
{
  "name": "database_query",
  "description": "Query the product database.",
  "input_schema": {
    "type": "object",
    "properties": {
      "query": { "type": "string", "description": "The database query." }
    },
    "required": ["query"]
  }
}
```